**I'm new to Promptfoo and poking around the claude-cookbooks summarization evaluation. Which file should I read first to see how it fits together, and what's in it?**

Open `promptfooconfig.yaml`, which the evaluation's README calls the heart of the setup. In the claude-cookbooks summarization evaluation, that file defines four sections: prompts, providers, tests and output. The prompts section brings in the prompts to test, the providers section configures Claude versions and their settings, and the tests section supplies inputs and expected outputs. The output section specifies the format and location of the evaluation results, and Promptfoo supports various output formats for it.